An open Safety Case file in Enterprise Frontier Safeguards (beta), where Anthropic asks your team to investigate messages, carries no closing explanation but can report a step Anthropic has already taken:

```json
{
  "status": { "type": "open" },
  "enforcement_action": null
}
```

In this excerpt the second field is `null`. Any action taken before the case was sent would appear as an object with a `type` in `enforcement_action`, and such a value calls for an alert. The closing explanation, `status.reason`, shows up only after `status.type` becomes `closed`, and it is `null` if Anthropic gave none.